A combined trial protocol can exist on disk and still be incomplete. The clinical-trial-protocol skill in the anthropics/healthcare repository covers this case in its Step 5 instructions: Claude is to tell the user that `waypoints/protocol_complete.md` was created but may be missing material, list the issues detected, and ask the user to verify by hand that all 12 sections are present. The message is a warning rather than an error, and it opens with "Warning: Protocol concatenation completed but verification found issues."